Counting strict tools is not enough to predict whether a Claude structured outputs request will compile. A request may stay within the cap of 256 tools with `strict: true` and still fail, because the API also bounds the size of the compiled schemas internally. All of the request's schemas matter together, since their combined complexity is what gets exceeded. The failure is a 400 error whose message is `Schema is too complex for compilation.` Limits can differ for Claude 5.5 and earlier models.